**Q: What does Artemis's CEO claim about alert backlogs, and does the company trust its own product enough to use it?**

Shachar Hirshberg, co-founder and CEO of the Claude-based security startup Artemis, addressed both in Anthropic's case study. "The investigation backlog for our customers didn't shrink. It disappeared," he said. He described helping customers "go from triaging a fraction of alerts, hoping the ones we skipped were benign, to having every single alert investigated with the same analytical rigor." On internal use, he added: "We also use Artemis internally to protect the company."